`web_search` in Claude Managed Agents (beta) should be `always_ask` if the agent handles data you would not want sent in a search query, and `always_allow` otherwise. Its `allowed_domains` list filters which sites results come from and leaves the query's content unrestricted. `web_fetch` should be `auto`, since a fetched URL can carry data to its site. Python `configs` entries for the cautious case:

```python
[
    {"name": "web_fetch", "enabled": True, "permission_policy": {"type": "auto"}},
    {"name": "web_search", "enabled": True, "permission_policy": {"type": "always_ask"}},
]
```